One-off tasks are well served by a prompt, since a prompt is an instruction at the level of a single conversation with Claude. Guidance that recurs is a different case. A formatting convention needed on Monday, again on Wednesday and again next month would have to be repeated every time if it lived only in prompts. Claude Platform removes that repetition with a mechanism that loads the guidance on demand across conversations: Agent Skills, reusable packages of instructions and resources.